**What a skill gives an agent**

A skill, in Claude Managed Agents (beta), is a reusable resource that lives in the filesystem and supplies domain-specific expertise. Its content falls into three kinds: workflows, context and best practices. With that expertise, a general-purpose agent becomes a specialist. Use is automatic: when a skill is relevant to the task at hand, the agent uses it. The pre-built Anthropic skill `xlsx`, which covers Excel tasks, is one example.